Developers who want to build location-aware applications with AI can find a plugin for that purpose in the Claude plugin marketplace on claude.com. It combines skills with MCP servers, and its listing sums it up as "Mapbox skills and MCP servers for building location-aware applications with AI." The plugin is called Mapbox, and the marketplace credits Mapbox as the maker.